**Why the head's session idles at `requires_action`**

After calling the custom tool `dispatch_analysts`, the head-of-research session in Anthropic's research-desk workshop (cwc-workshops on GitHub) sits idle at `requires_action`, because Claude Managed Agents is waiting for the app's server to reply. The server learns of the call from an `agent.custom_tool_use` event on the head's stream. It must then run the analysts, compile their scorecards and return them in a `user.custom_tool_result` that is matched using the tool-use event's id. Participants write this handler in Act 5, in `src/lib/orchestrator.ts`, at TODO(workshop-7).